**Create Skill Version on Claude Platform on AWS**

On Claude Platform on AWS, Create Skill Version is reached at `https://aws-external-anthropic.$AWS_REGION.api.aws/v1/skills/$SKILL_ID/versions`. The request posts `files[]` form data to make a new version of the skill, authenticates with `$ANTHROPIC_AWS_API_KEY` as a bearer token, and names the workspace in the `anthropic-workspace-id` header.

```bash
curl https://aws-external-anthropic.$AWS_REGION.api.aws/v1/skills/$SKILL_ID/versions \
    -H 'Content-Type: multipart/form-data' \
    -H 'anthropic-version: 2026-10-21' \
    -H "Authorization: Bearer $ANTHROPIC_AWS_API_KEY" \
    -H "anthropic-workspace-id: $ANTHROPIC_AWS_WORKSPACE_ID" \
    -F 'files[]=@/path/to/file'
```